Claude Platform on AWS offers fallback credit, the Messages API beta that reduces the cost of retrying a refused request on another model, for eight models. They are Claude Fable 5.2, Claude Fable 5.1, Claude Fable 5, Claude Opus 5.6, Claude Opus 5.5, Claude Opus 5, Claude Sonnet 5.6, and Claude Sonnet 5.5. The list for this platform contains no Claude Mythos model.